Halfway through a Model Context Protocol (MCP) working group call, two attendees begin comparing their companies' profit margins. Jamal, a developer on the call, feels uneasy. His instinct is to mute himself and wait for the topic to pass.

Staying silent is not enough under the MCP Antitrust Policy. It covers Project Meetings, which are project-related or sponsored meetings, conference calls and other forums, and it bars discussion of data that bear on prices, including margins. When a discussion appears to violate the policy or the antitrust laws, participants must protest against it. If the discussion continues, they must leave the meeting. They must also insist that the protest be noted in the minutes. So Jamal objects aloud, asks that his objection be recorded, and drops off the call if the comparison goes on.